**Q: We built on the Express TypeScript scaffold from the `build-mcp-server` skill. My understanding is that it's an ordinary Node app we can containerize and host anywhere. Correct?**

Correct. The `build-mcp-server` skill, part of Anthropic's `mcp-server-dev` plugin, says its Express scaffold for a remote streamable-HTTP MCP server runs on any Node host, and it lists Render, Railway, Fly.io and a VPS as examples. To containerize it, start from the `node:20-slim` image, copy the code in, then install and run:

```bash
npm ci
node dist/server.js
```

A server written with FastMCP, the Python framework that the skill also recommends, is deployed the same way with a Python base image. The skill's Cloudflare Workers path differs in that it uses a Workers-native scaffold in place of Express.